A theatre's costume shop tracks garments in an inventory database, books fittings through an internal API and keeps patterns in shared folders. Designers want to ask, "Do we have Edwardian coats free in March?" The developer is unsure whether a well-written prompt would be enough.

The test for tool use with Claude is whether the task requires something the model can't do from text alone. Describing Edwardian tailoring is possible from text. Checking which coats are free is not, because the answer lives in the shop's systems. Calling into existing databases, internal APIs and filesystems is a core case for tool use, which bridges natural-language requests and the systems that fulfill them.

The developer describes each operation as a tool schema in the Claude API request's `tools` array. Claude determines when to call one, the application runs the query, and the output goes back in a `tool_result` block.